"Anthropic managed", in the product name Claude Models on Google Cloud (Anthropic managed), says who runs the service: Anthropic operates the Claude API. The customer reaches that API through a Google Cloud project, which covers three jobs:

- **Authentication:** callers present Google credentials.
- **Access control:** Google Cloud IAM decides who is allowed to do what.
- **Billing:** charges go through Google Cloud Marketplace.

Google Vertex AI is arranged differently, because Google is the operator there.